Keeping the business moving on the security team's terms, and not around them, requires that security leaders deliberately accept the agent risks they can manage. That acceptance becomes possible once agentic risk has been made legible and bounded. This is the job description that Anthropic Deputy CISO Jason Clinton gives chief information security officers in his guide to agentic AI, where he states that achieving zero risk is not a CISO's responsibility.